**What value goes in `CMA_PG_USER`? Compose refuses to start self-hosted Claude Managed Agents without it.**

That depends on whether the stack is new. On a fresh install, the error `required variable CMA_PG_USER is missing a value` goes away when you add this line to `.env`:

```text
CMA_PG_USER=cma_server
```

Then start the stack again:

```bash
docker compose up --build -d
```

If you are upgrading a stack that already exists, leave that line out, even though the error text is identical. Upgrades have their own fix for a missing `CMA_PG_USER`, and you should follow that procedure. Adding the line is for new installs only.